**The plugin `agent` setting in Claude Code is deprecated**

The `agent` setting of a Claude Code plugin is deprecated, and Claude Code flags it with this message:

```
A plugin's `agent` setting is deprecated
```

A related message about the same setting is `Plugin "<name>" set this session's agent`, where `<name>` is the plugin's name. Both messages point to the plugin's `agent` setting as the thing to look at.